**Finding token, cache and server tool counts for a run**

Token and tool accounting for a Python Claude Agent SDK run sat in one place in the "Hosting your agent" output (Claude Cookbook, May 22, 2026). Basic counts were `input_tokens` and `output_tokens`. Cache activity appeared as `cache_creation_input_tokens`, `cache_read_input_tokens` and a `cache_creation` breakdown into `ephemeral_1h_input_tokens` and `ephemeral_5m_input_tokens`. Under `server_tool_use` were `web_search_requests` and `web_fetch_requests`. The remaining entries were `service_tier`, `inference_geo`, `iterations` and `speed`. The container for all of them was the `usage` object of the final `ResultMessage`.